After auditing his chat server, an open-source maintainer finds a handler that runs before login by accident, is active by default, and serves nothing the default setup needs. He wonders whether that observation goes anywhere.

In the Claude Security plugin's attack-surface-analysis pipeline, the stages compose. Stage 2, the Early Reachability Audit, calls such a handler unintended-early: nothing about its function requires running before the boundary. When an unintended-early path is reachable in the default configuration and unused by default functionality, the audit marks it as a candidate for gating in a future stage-1 run, since stage 1 gates what default functionality does not use. Both conditions must hold. The audit also feeds forward: the authentication boundary and the state guards it records go into the handoff, `handoff.md`, as enforcement points for stage 3, which studies how non-default configuration combinations interact.